# Onboarding memo: how our service uses Claude Managed Agents

Welcome to the team. Before you open the TypeScript codebase, here is why our request handlers start sessions but never create agents.

Agents in Claude Managed Agents are persistent. Creation happens a single time, the agent ID gets saved, and each call to `client.beta.sessions.create` afterwards passes that saved ID. An `agents.create` call inside the request path is a mistake, and reviewers will send it back.

Our agents and environments are defined as files under version control. To change one, edit its file and sync it with `ant apply`, a command of the `ant` CLI. Anthropic recommends this approach over creating them in code. The SDK methods `client.beta.agents.create` and `client.beta.environments.create` remain available for situations where provisioning must be programmatic, and even then the call lives in setup.

You will hear two terms for this division. The *control plane* means creating and updating agents and environments, and the CLI owns it. The *data plane* means running sessions with the stored agent ID, and our application code owns that.

For your own machine, install the SDK and build the client without arguments:

```bash
npm install @anthropic-ai/sdk
```

```typescript
import Anthropic from "@anthropic-ai/sdk";

const client = new Anthropic();
```

The client finds credentials by itself: an `ANTHROPIC_API_KEY` variable, an `ANTHROPIC_AUTH_TOKEN` variable, or a profile from `ant auth login`. This default is the preferred one for local development. Please don't hardcode a key. Writing `new Anthropic({ apiKey: "your-api-key" })` is reserved for code that has to inject one particular key.